**Design note: where "async" lives in Claude's async tools**

Async tools on the Messages API (Claude Opus 4.8 and newer models, no beta header of their own) let an application acknowledge a slow custom tool call at once and return the outcome later. The choice to run a call this way is expressed in the conversation rather than in the tool schema.

A tool used asynchronously has a plain definition with no async setting:

```json
{
  "name": "run_tests",
  "description": "Run the test suite of one package. A run takes minutes.",
  "input_schema": { "type": "object", "properties": { "package": { "type": "string" } }, "required": ["package"] }
}
```

The one addition to `tools` is the wait tool, declared next to the custom tools with just two fields: `{ "type": "wait_20261101", "name": "wait" }`. Claude calls it when it has nothing else to do or say until a result arrives.

What makes a call async is its first result, the `tool_result` block in the `user` message right after the call. The application sends it immediately, marked as running:

```json
{ "type": "tool_result", "tool_use_id": "toolu_01", "content": "Started job 12. The tests are still running.", "status": "running" }
```

Any result for `toolu_01` that follows is called a late result.

A typical exchange therefore takes five messages: the user's task, Claude's `tool_use` for the slow tool, the user message with the running result, Claude's text plus a `wait` call, and a user message with the wait result and the final result that ends the call. The request right after the slow call contains only the first three messages, and it declares the same `tools` as the request that follows it.